The `betas` list of `anthropic_beta_tunnel`, the MCP tunnel resource in the Anthropic Terraform provider, holds extra values for the `anthropic-beta` header. The API may stop accepting one of those values. When that happens, the remedy has two steps: correct the list in the configuration, then apply it with refresh turned off:

```shell
terraform apply -refresh=false
```